**Q: I assumed Shortcut and Hex mostly use Claude Opus 4.6 to generate code. Is that the focus of their webinar with Anthropic?**

That assumption misses one of the session's listed topics. Anthropic's page for "Building Products on Claude Opus 4.6 — A Customer Success Story with Shortcut and Hex" has a topic called "Beyond code generation." According to Anthropic, both companies are using Claude Opus 4.6 for sophisticated, non-coding use cases inside their products, and Anthropic says those uses "push the frontier of what AI can do inside a product." Viewers of the on-demand webinar are told they will learn how Shortcut and Hex each apply the model to that kind of work.